# Who may call a tool: `allowed_callers` on the Claude API

Programmatic tool calling lets Claude write Python code that calls your tools from inside a code execution container, so that each call does not need its own round trip through the model. The feature is stable on the Claude API, runs on supported models such as Claude Opus 5.6 (`claude-opus-5-6`), and requires the code execution tool at version `code_execution_20260120` or later.

The switch is a field on each tool definition, `allowed_callers`, which names the contexts that can call the tool. To turn programmatic calling on, put the `code_execution` tool in the request's tools list and add `"allowed_callers": ["code_execution_20260120"]` to every tool that Claude should call from code.

| Value | Meaning |
|---|---|
| `["direct"]` | Claude is guided to call the tool directly. This is the default when the field is omitted. |
| `["code_execution_20260120"]` | Claude is guided to call the tool only from within code execution. |
| `["direct", "code_execution_20260120"]` | Claude may call the tool either way. |

A direct call is traditional tool use, in which the model itself emits the `tool_use` block. Listing both callers is valid, but picking one per tool is recommended, since it tells Claude more clearly how the tool is best used.

The word "guided" in the table is deliberate. `allowed_callers` shapes how the tool is presented to Claude, and it is validated against `tool_choice`, but the API does not hard-block direct calls. Claude Opus 5.6, like the other supported models, is strongly guided to respect the setting, yet a client should be ready to receive a direct `tool_use` for any tool it defines. The field is not a security boundary.